**Q: A scheduled job of ours fires thousands of Claude API calls at once and collects a pile of 529s. What design changes would reduce them?**

A 529 Overloaded error (`overloaded_error`) is caused by high API demand or by service capacity being reached. Keep retrying with exponential backoff as the baseline, then consider three further measures:

1. Spread the requests over time, so the job runs across a longer window and not in one burst.
2. Implement request queuing, so calls wait their turn in your own system before being sent.
3. Use a different model. Haiku is often less loaded, though "often" is not a guarantee.

For a job that launches everything at the same moment, the first two address the burst directly. Switching models is an option for the calls where a different model suits the work.